**Two log messages that mean an email listener was not loaded**

A console line of the form `Invalid listener ${filename}: missing config or handler` in the email-agent demo (anthropics/claude-agent-sdk-demos, Claude Agent SDK) means the TypeScript file imported but did not export one of its two required members, so it was skipped:

```typescript
const module = await import(filePath);
if (!module.config || !module.handler) {
  console.error(`Invalid listener ${filename}: missing config or handler`);
  return;
}
```

A line of the form `Failed to load ${filename}:` means an error was caught during loading, such as a failed import, and loading moved on to the remaining listeners. Both come from the try-catch block around the dynamic `import(filePath)` call.